Suppose you upload a document to OneDrive, ask Claude about it right away, and Claude doesn't find it. Waiting and trying again is the recommended step for a new file like this. With Claude's Microsoft 365 connector, which searches OneDrive and, for work or school accounts, SharePoint, recently uploaded documents can need time to be indexed.